**Q: How do I make sure my Claude Agent SDK agent never runs shell commands, whatever else is configured?**

Put the tool in the deny list. The option is `disallowed_tools` in Python and `disallowedTools` in TypeScript, and it blocks the listed tools regardless of other settings. Shell commands go through the built-in `Bash` tool, so the value to use is `["Bash"]`.

Merely leaving `Bash` out of `allowed_tools` / `allowedTools` doesn't achieve the same thing. That option only auto-approves tools, and unlisted ones remain available, with approval decided by the permission mode and the `canUseTool` callback. The disallow option is the one that blocks a tool.